# Worked example: one SSH remote session, two unrelated complaints

A developer uses Claude Desktop 20.10192.0 with the device's OpenSSH client to open an SSH remote session on a Linux host where the organization's policy sandbox runs. She starts the session in a subfolder of her repository. She has a local MCP server, added under **Settings > Developer**, that starts slowly.

**Complaint 1: "My tools were missing."** She saw `Setting up your MCP servers on <host>…`, followed by `This message went without your MCP servers. If you need them, send it again once they're connected.`

From version 4.4212.0, with the device's OpenSSH client, Claude Desktop can hold the first message for up to ten seconds for these local servers. The notice appears when the engine (Claude Code on the host) doesn't receive them in time. She should let Claude finish responding, and only then resend.

Her version adds a second rule. From 20.10192.0, a new session's first message can also leave without a server that needs more than about five seconds to start, and that server's tools become available to Claude in a later message once it has connected. If tool search were off, or her version were earlier, the first message would wait up to about 30 seconds for such a server.

**Complaint 2: "Git is broken."** A Git command printed `Unable to create '<path>/.git/index.lock': Read-only file system`.

The administrator notes that this isn't one of the two separate cases: no `allowedWorkspaceFolders` entry has `mode` set to `ro`, and the message doesn't contain `unable to unlink old`. The cause is the subfolder, because Git commands fail this way under the policy sandbox on Linux when the session opens below the repository's top. She starts a new session at the top of the repository.